**Only want to see deletions in a memory store's history. Possible?**

Yes, filter on `operation`. Every memory version, the immutable snapshot that Claude Managed Agents memory stores (public beta) record for each change to a memory, has an `operation` field with one of three values: `"created"`, `"modified"` or `"deleted"`. `memory_versions.list` accepts `operation` as a filter, so you can request one kind of change. In Python:

```python
for v in client.beta.memory_stores.memory_versions.list(store.id, operation="deleted"):
    print(f"{v.id}: {v.operation}")
```

Swap in `"created"` to see memories added at new paths, or `"modified"` to see changes to existing ones. Results are paginated and arrive newest first.